**Speakers in Zoom Events are created under a session path, aren't they, the way interpreters are?**

No. The Speakers operations in the Zoom Events API sit directly under the event, and none of their paths contains a session ID. There are five, shown here with their operation IDs:

```
GET    /zoom_events/events/{eventId}/speakers              getSpeakers
POST   /zoom_events/events/{eventId}/speakers              createSpeaker
GET    /zoom_events/events/{eventId}/speakers/{speakerId}  getSpeaker
PATCH  /zoom_events/events/{eventId}/speakers/{speakerId}  updateSpeaker
DELETE /zoom_events/events/{eventId}/speakers/{speakerId}  deleteSpeaker
```

The first two list an event's speakers and create a new one. The remaining three take a speaker ID and get, update or delete that speaker. Note that `getSpeakers` (plural) is the list and `getSpeaker` fetches one.